Suppose a script resends the same `authorization` header value to a telemetry destination in the beta Claude API, the resource that registers an OpenTelemetry collector for an organization. Nothing differs from what was stored, yet the destination's last-changed time advances anyway. Any update that supplies a header value has this effect, whether or not the value matches the earlier one. The field that gets the new time is `updated_at`.